`modernize-verify`, from the code-modernization plugin for Claude Code, makes two coverage checks on a same-stack uplift. It walks the test files of the legacy code and of the working copy, and a removed file, or more than a quarter changed, becomes a gap for a person to review. It can detect only that files changed, not that assertions were weakened. It also lists every Behavioral-silent delta in `DELTA_CATALOG.md` that lacks a test in the working copy naming its site's file, and advises adding a characterization test at that site.